The supported-model list of the Safety Cases API, a beta part of Anthropic's Compliance API for listing, reading, and responding to Safety Cases, has 20 entries. By family, they are:

* Fable: `claude-fable-5-2`, `claude-fable-5-1`, `claude-fable-5`
* Mythos: `claude-mythos-5-2`, `claude-mythos-5-1`, `claude-mythos-5`, `claude-mythos-preview`
* Opus: `claude-opus-5-6`, `claude-opus-5-5`, `claude-opus-5`, `claude-opus-4-8`, `claude-opus-4-7`, `claude-opus-4-6`, `claude-opus-4-5-20251101`
* Sonnet: `claude-sonnet-5-6`, `claude-sonnet-5-5`, `claude-sonnet-5`, `claude-sonnet-4-6`
* Haiku: `claude-haiku-5-5`, `claude-haiku-4-5-20251001`